**Troubleshooting: Claude Says It Has No Up-to-Date Information**

**Symptom.** A user of your Claude-powered application types "What's the weather in San Francisco, California?" and gets a reply along the lines of "I'm sorry, but I don't have access to up-to-date weather information." People who came for real-time data find this frustrating, since Claude could help if it had the current information.

**Cause.** The application is calling Claude without tools. In that default state, Claude's knowledge is limited to its training data. It has no route to real-time data, current events or external systems, so it cannot know today's weather.

**Fix.** Add tool use, the feature that sets up a structured channel through which Claude requests fresh information and your application delivers it.

**What to check first.** Look at the first message your application sends, known as the initial request. It should carry the user's question together with instructions on how to get extra data from external sources. For the weather case, that means the prompt contains details about how weather data can be retrieved.

**What a working exchange looks like.**

- Claude recognizes that the question depends on current information and asks for weather data for San Francisco.
- Your server calls a weather API and obtains the real-time conditions.
- Your application sends those conditions back to Claude.
- Claude merges the conditions with the user's question and gives an accurate, current answer.

If the exchange stops after Claude's request, confirm that your server makes the weather API call and returns the result, because that part of the flow runs in your code.